**How to prepare for a brand check in PowerPoint with the auxi plugin for Claude**

The auxi plugin, listed in the Claude marketplace, lets Claude check a PowerPoint deck against an organization's brand guidelines and fix fonts and colors that do not match them. Claude works on the presentation through the auxi add-in, so the preparation is mostly a matter of getting that add-in ready.

1. Confirm that your auxi license is active. The plugin requires one.
2. Make sure that the auxi add-in is installed in Microsoft PowerPoint.
3. Check that the add-in is running and that you are signed in to it. Installation alone does not meet the plugin's requirements.
4. Open the deck that you want checked. A presentation has to be open for Claude to work in it.
5. Ask Claude to check the deck against your brand guidelines.
6. Ask Claude to fix the off-brand fonts and colors.

Seven of the tools listed for the plugin have names that refer to checking, fonts, colors or themes:

- `brand_check`
- `checker_scan`
- `checker_fix`
- `change_fonts`
- `edit_colors`
- `get_presentation_colors`
- `get_theme_info`

The marketplace listing gives these tools by name only, without describing each one. If Claude cannot work on the deck, the stated requirements are the things to recheck: the active license, the add-in installed, running and signed in, and the open presentation.